The list endpoints of the Claude Admin API, which manages an Anthropic organization, return results in pages, and eight SDKs can fetch the later pages by themselves.

| SDK | Auto-paging mechanism |
| --- | --- |
| Python | the iterator that the list call returns |
| TypeScript | `for await` |
| C# | `Paginate()` |
| Go | `ListAutoPaging` |
| Java | `.autoPager()` |
| PHP (0.55.0+) | `->pagingEachItem()` |
| Ruby | `.auto_paging_each` |
| Rust | `.auto_pager()` |

curl is the contrast. `GET /v1/organizations/users?limit=10` answers with one page, and the caller handles cursor pagination to obtain the rest.